A shared request builder that attaches sampling settings to every call is a hazard once those calls go to Claude Haiku 5.5. Settings carried over from Claude Haiku 4.5 code can produce an error on the newer model. The remedy is omission, so the builder should stop adding them for this model. The parameters in question are `temperature`, `top_p`, and `top_k`.